**Troubleshooting identity-provider sign-in in Claude Desktop on 3P**

These entries concern `inferenceIdpOidc`, the key (version 2.7032.0 onward) that defines the organization's OpenID Connect identity provider when `inferenceCredentialKind` is `external-idp`.

**Users must sign in again whenever the token expires.** Look at `scopes`. With no value, the browser sign-in asks for `openid profile email offline_access`. In ID-token mode a custom list gets no automatic `offline_access`, so add it to the space-separated string yourself.

**The authorization server calls `offline_access` an unknown scope.** In access-token mode the app appends that scope because `appendOfflineAccess` defaults to true, and the scope is what gets a refresh token for silent refresh. This rejection is the only reason to set the boolean to false. After doing so, list the server's own refresh-token scope in `scopes`.

**The app rejects the sign-in callback over its referrer.** The authorization URL's host is accepted as the referrer, and `additionalRedirectReferrerHosts` admits further hostnames, separated by spaces. The app log names the host that was refused, and that is the name to enter.

**AD FS does not match the `resource` value.** The attribute has to equal an identifier of the relying-party trust. A bare name or a GUID fails because a value with no scheme is sent as `https://<value>`. Give the trust an identifier of the form `https://…` or `urn:…` and use it. Users sign in again after the change.

**Amazon Bedrock does not take the token.** Bedrock itself does not accept the identity provider's token. Point `inferenceBedrockBaseUrl` at a proxy that checks it, and list your models in `inferenceModels`.